A bucket failure under Enterprise Frontier Safeguards (EFS, beta) on Claude Platform on AWS puts data at risk. While your customer-owned bucket isn't working, Anthropic is unable to write to it. The unwritten data isn't held indefinitely: roughly 1 day after it was sent, Anthropic deletes whatever portion it hasn't recovered. Tell your Anthropic account team the moment you spot the problem.